Classifying every offering in a product is a step that Claude Platform's zero data retention (ZDR) eligibility rules call for in one situation. It applies when the people using the product or service from outside your company have no ability to prompt the model or direct it. Your own staff aren't part of that group, since the definition covers outsiders only. The rules call these outside people end users.